**Q: I own our Enterprise org. How do I get Claude reviewing pull requests on our github.com repos?**

To set up Code Review for Claude Code (Team and Enterprise plans, not available with zero data retention):

1. Open Organization settings > Claude Ship (claude.ai/admin-settings/claude-ship).
2. Turn on the switch under Review and click "Turn on." If a "Connect GitHub" window opens, click "Connect" and authorize Claude on GitHub.
3. Install the Claude GitHub App to your GitHub organization, which requires permission to install GitHub Apps there.
4. Choose the repositories to enable.
5. Pick a trigger for each repository in the **Review Behavior** dropdown.

These steps cover github.com. Repositories on a self-hosted GitHub Enterprise Server (GHES) instance follow a separate setup guide, "Claude Code with GitHub Enterprise Server."